Summarize at 100,000 input tokens, stop after each summary, and allow 3,000,000 tokens overall: that is an example budget setup for the Claude Messages API in Python. The overall limit and the counter are client values, `TOTAL_TOKEN_BUDGET = 3_000_000` and `n_compactions = 0`. The first two behaviors are requested together in one `compact_20260112` edit, which enables threshold compaction (beta, `betas=["compact-2026-01-12"]`), through its `trigger` and `pause_after_compaction` fields.

```python
TRIGGER_THRESHOLD = 100_000

context_management = {
    "edits": [
        {
            "type": "compact_20260112",
            "trigger": {"type": "input_tokens", "value": TRIGGER_THRESHOLD},
            "pause_after_compaction": True,
        }
    ]
}
```